To get an image analyzed in real time on an Android device, a user can either take a new picture or upload a file for Claude to examine. Anthropic groups both options under the label "vision capabilities." They were among the features named on July 16, 2024 in Anthropic's announcement of the Claude Android app, which launched with Claude 3.5 Sonnet available.